`ant beta:sessions create` starts a session in the docker-memory demo of Anthropic's claude-quickstarts repository. It can run from any terminal or machine that has the same `claude-lock.json`. The agent, environment and store IDs are read from that lockfile with `jq`, keyed by the file that declares each resource, and the first message is passed as an initial event.

```sh
agent=$(jq -r '.resources["./agents/memory-demo.md"].id' claude-lock.json)
environment=$(jq -r '.resources["./environments/self-hosted.yaml"].id' claude-lock.json)
store=$(jq -r '.resources["./memory_stores/user-preferences.yaml"].id' claude-lock.json)
ant beta:sessions create --agent "$agent" --environment-id "$environment" \
  --resource "{type: memory_store, memory_store_id: $store, access: read_write}" \
  --initial-event "{type: user.message, content: [{type: text, text: 'Remember that I indent with tabs, 3 wide.'}]}"
```